Two Google Cloud projects cannot hand a paused turn to each other on Claude Models on Google Cloud (Google managed). If a staging project receives a resumption token from Resumable Messages (beta, header `resumption-2026-10-08`), the resuming request has to come from that staging project, not from production. The general rule binds a token to the receiving organization and workspace. On this platform the role of both is filled by the Google Cloud project, which is what determines the token's scope.